**Q: I keep everything in Notion and I'm a bit nervous. If I set the small-business plugin to deliver there, could it clobber one of my pages? And what if Notion isn't hooked up that day?**

Anthropic's small-business plugin has rules for both. Under the `notion` output preference, a skill creates the deliverable as a Notion page through the Notion connector, in the workspace location you chose, and says the preference is why. Creating a page is a write, so the plugin's style guide has the skill name the destination before creating anything and never overwrite an existing page. If Notion is not connected on that run, the skill says so and falls back to the visual artifact, the plugin's house-style HTML page, rather than blocking the deliverable.